The operations head of a diagnostic lab is budgeting for an AI assistant in Slack. She wants it active only in a handful of channels that her compliance lead has cleared as free of protected health information (PHI), and she needs to know which subscription allows that.

Claude Tag is the Claude app that works in Slack channels, and limiting it to approved channels requires an Enterprise plan. The reason is that the Enterprise plan has the setting that turns Claude on or off for an individual channel. The plan comes in addition to the general prerequisites for Claude Tag and does not replace them.

She should also check her Claude organization's policies. Claude Tag isn't available where Zero Data Retention, customer-managed encryption keys, or the HIPAA configuration for Claude Code (local mode) and Cowork (local mode) applies.